**Exercise: find the errors in this Kubernetes upgrade plan**

A team runs self-hosted Claude Managed Agents 0.15.0 on Kubernetes under Argo CD, with the earlier object names and the sample server API key. Their draft plan has six mistakes.

1. Stop clients and our workers, then wait 6 minutes.
2. Re-create the `cma-server-keys` Secret with only the new `CMA_SERVER__API_KEY`.
3. Leave Argo CD syncing.
4. Restart the servers and read the logs later.
5. Ignore old logs, because the upgrade retires leaked keys.
6. Keep the deny rule on `sub` in our agent token verifier.

**Answers**

1. The wait is 1 minute longer than `sandbox.idleTimeout`, so that sandboxes save memory store files. On 0.15.0 or earlier the default wait is 31 minutes. Six minutes is the default for later releases.
2. With the earlier names, the Secret is `cma-onprem-server`. It also holds the encryption key, so edit that one value only.
3. Automated sync can undo changes and restart what was stopped. Keep it off until everything runs again and the tool's source matches the deployment.
4. The restart erases the logs. Save them first:

   ```bash
   kubectl -n cma-server logs -l anthropic.com/role=server --prefix --tail=-1 > incident.log
   ```

   Scale the server Deployment to zero, scale it up once the pods are gone, then hand clients the key and start them and the workers.
5. Exposed secrets stay valid until replaced. If `cma-server-admin` ever received an environment key in place of an ID, search logs for `sk-ant-oat01-...` and replace each key found, even before upgrading.
6. Upgrades from 0.17.0 or earlier change the `sub` format, and the rule silently stops applying. Match `agent_id`, plus `iss` when several issuers are trusted. A rule tied to `sub` must cover the current value and the form ending `/issuers/<tenant>/agent/<agent-id>`, where the tenant is normally `default`.